Might a customer see parts of your prompts? Who is affected if a key or bucket fails? Both answers depend on whether you or the customer holds the key and the bucket that receives Claude safety data. Anthropic's recommendation is that you keep them, and hand that role to a customer only when the customer needs their own. This is the key-and-bucket decision in Enterprise Frontier Safeguards (EFS) for customer traffic, a feature currently in beta.